# How to add a label-gated GitHub trigger to a Claude Code scheduled task

This guide takes an existing Claude Code cloud scheduled task that ports changes to another branch and makes it run only when a maintainer tags a pull request. Cloud scheduled tasks, formerly routines, are in research preview. The repository needs the Claude GitHub App, and the web UI prompts you to install it if it's missing.

1. Go to claude.ai/code/routines and click the task.
2. Open the menu next to the task's name and select **Edit**. The **Edit scheduled task** dialog opens. The same dialog changes the name, prompt, repositories, environment, connectors, and any existing trigger.
3. Click **+** in the **Trigger** row and select **GitHub event**.
4. Choose the event. The categories are Pull request, Release, and Issue, and in each you can select a single action, such as `pull_request.opened`, or all actions. A backport needs a Pull request event.
5. Add a filter so that labels include `needs-backport`.
6. Click **Save changes**. Edits apply only after this click. API token actions are the exception, since they take effect immediately without **Save changes**.

**Public repositories:** the label alone isn't enough. A session starts only when the pull request's author and the person who caused the event, here whoever added the label, both have write access to the repository.

**Other filters:** step 5 can express different goals. For a reviewer focused on authentication code, combine base branch `main` with head branch contains `auth-provider`. For a task that works on PRs while they are still drafts, set is draft to `true`.